The support team lead notices a Claude Code agent posting in the billing channel on Slack, although she remembers it being set up for the support channel. She asks an administrator whether it was reassigned or just given more reach.

The Compliance API feed, `GET /v1/compliance/activities`, distinguishes the two with separate pairs of activity types.

A binding is the agent's assignment to a Slack channel or workspace as its dedicated agent. `ccr_agent_slack_binding_created` records the assignment, and `ccr_agent_slack_binding_deleted` records its removal.

An access scope lets the agent read or write in an additional Slack channel beyond the one it is assigned to. `ccr_agent_slack_access_scope_created` records the grant, and `ccr_agent_slack_access_scope_deleted` records the revocation.

The administrator filters `activity_types[]` on all four values and sees which kind of change reached the billing channel.